**Is there a ceiling on line count when Claude views a memory file?**

Yes, the recommended limit is 999,999 lines. When Claude's memory tool (`memory_20250818`) sends a `view` command for a file longer than that, your client-side handler should return this error text:

```text
File {path} exceeds maximum line limit of 999,999 lines.
```

Replace `{path}` with the requested path. For an oversized `/memories/notes.txt`, the message reads `File /memories/notes.txt exceeds maximum line limit of 999,999 lines.`

The error applies only above the limit, so a file with exactly 999,999 lines doesn't trigger it. Because the memory tool runs in your application, this check belongs in the handler that serves the file.